AI Fluency for Students, a course on Claude Academy, ties fluency to judgment about automation. Among the key takeaways of its first lesson is that being fluent means making thoughtful decisions about what to automate and what not to automate. Both sides of the choice count, so deciding to leave a task unautomated is part of fluency too.